Two features share one backend at a translation bureau: a viewer that shows staff Claude chats, and a newer button that removes them. The viewer works. The button fails, using the same key, with this 403 `permission_error`:

```text
Missing required scopes. Got: ['read:compliance_user_data'] Needed: ['delete:compliance_user_data']
```

Claude's Compliance API grants reading and deleting through separate scopes, the permissions a key carries, so that read-only audit keys cannot delete content. Reads of user content accept `read:compliance_user_data` or the read-only audit scope `read:org_audit`. A `DELETE` on chats, files, projects or code artifacts requires `delete:compliance_user_data`.

The existing Compliance Access Key (`sk-ant-api01-...`) cannot be upgraded, because its scopes are fixed at creation. The developer creates a new one with `delete:compliance_user_data` selected and gives it to the button's code path. Deletes through this API are permanent.